An Admin API key with just the `read:plugins` scope gets a 404 if it asks for a Plugin version in an organization other than its own. The same holds for every key except a `read:org_audit` or `read:compliance_org_data` key that was created for all linked organizations of a parent. These ordinary keys may still supply their own organization's ID. The rule applies to the `organization_id` query parameter of Get Plugin Version in the Plugins API for Claude Enterprise.